**A conversation carried across organizations**

Picture a developer whose Claude Code conversation comes from one organization and who tries to continue it under a different one. The attempt can fail, and the same holds for an application built on the Claude Agent SDK that continues such a conversation. The failure arrives as HTTP 403, the status that the Claude API pairs with `permission_error`.